**Comparison: Slash Commands or the Project Bootstrap Agent for RevenueCat Setup**

The RevenueCat plugin for Claude Code, which manages a RevenueCat in-app purchase backend, offers two routes to setting things up. It has four slash commands (`/rc:status`, `/rc:create-app`, `/rc:create-product`, and `/rc:apikey`) and three specialized agents for more involved tasks (Project Bootstrap, Troubleshooting, and Paywall Builder). Two of the commands and one of the agents create apps or products.

| | `/rc:create-app` | `/rc:create-product` | Project Bootstrap agent |
|---|---|---|---|
| Kind of tool | Slash command | Slash command | Agent |
| Scope | An iOS or Android app | Subscriptions, consumables, or one-time purchases | Apps, products, entitlements, and offerings |
| Style | Walks the user through setup | Guides the user through creation | Automates full project setup from scratch |
| Example input | `/rc:create-app ios com.myapp.bundle` | `/rc:create-product subscription monthly` | "help me set up RevenueCat from scratch" |

Each command covers one kind of object. The app walkthrough includes store credentials and SDK code snippets, and its example sets up an iOS app, with `com.myapp.bundle` serving as a placeholder bundle ID. The product example yields a monthly subscription.

Project Bootstrap takes different input. The user tells it which platforms to target and what the monetization model is, and the agent then creates apps, products, entitlements, and offerings in the correct dependency order. Its example launch is a plain-language request in place of a slash command, and its scope reaches entitlements and offerings as well as apps and products.